**Q: What does `validate_document` catch in the Claude Cookbook content moderation guide?**

It's the static checker for compiled rulesets in "Content policy enforcement with Claude," and the guide demonstrates three kinds of error:

- An invented field, such as `creative_has_disclamer`, reported as an unknown field along with the available ones.
- An enum value outside its set, such as `liquor` for `ad_category`.
- A context key leaking into `when`, the violation condition, which may read only extracted fields.

The third case looks like this in Python:

```python
{
    "id": "bad3",
    "action": "block",
    "scope": {"field": "ad_category", "op": "eq", "value": "gambling"},
    "when": {"field": "state", "op": "eq", "value": "NJ"},
}
```

`state` is placement context and belongs in `scope`, so the message starts `bad3.when: unknown field 'state'`. During a live compile, these exact messages are sent back to Claude to fix.